**Before rolling out Claude Models on Google Cloud (Anthropic managed), is there a Google Workspace setting I should check so that admins can reach the Claude Console?**

Check **Unconfigured third-party apps**, found in the Google Admin console at **Security > Access and data control > API controls > Settings**. Google treats the Claude Console as a third-party app. When that setting has any value other than **Allow users to access any third-party apps**, Google can block people instead of showing them the consent screen that asks them to allow the Claude Console. Your Google Workspace or Cloud Identity administrator controls the setting, and blocked people can't use the Claude Console until that administrator allows it. An administrator who restricts Google services might also need to allow it.